**Claude Sonnet 4.6 and Azure-hosted Foundry**

Claude Sonnet 4.6 is not listed for adaptive thinking on Microsoft Foundry (hosted on Azure). The Sonnet versions that do support it there are Claude Sonnet 5.6, Claude Sonnet 5.5, and Claude Sonnet 5, and Claude Haiku 5.5 joins them. All four work through the Messages API. Adaptive thinking is Claude's approach of deciding afresh on every request whether reasoning is needed and how long it should run.